# Decision guide: terminal text, Claude Code artifact, or your own deployment

Claude Code can turn session output into an artifact, a live web page on claude.ai (Pro, Max, Ultra, Team, and Enterprise plans, with additional availability requirements). Three questions settle whether to use one.

**Is the output easier to see than to read?** Choose an artifact when terminal text is the wrong medium, meaning the result is better looked at and interacted with than read one line at a time. Claude can draw on whatever the session can reach, such as the codebase and data fetched through connected tools.

**Does your need match a known pattern?**

| You want to | Ask for |
| :- | :- |
| Guide a reviewer through a pull request | A walkthrough with annotated diffs |
| View data the session already pulled | A dashboard |
| Compare design or implementation options | A side-by-side layout |
| Follow a long-running task | An investigation timeline that fills in as it runs |
| Avoid pasting output into Slack | A link to send a teammate |
| Show current status on every visit | A board that pulls fresh data through MCP connectors each time someone opens it |

The last row brings an extra step. Connector calls are a runtime capability of the page, as are file downloads. Outside `bypassPermissions` mode, Claude Code asks for your approval before a publish that declares runtime capabilities; in auto mode, the classifier reviews the publish instead.

**Does the tool need a backend?** If you are building an internal tool that requires one, skip the artifact and deploy the tool on your own infrastructure.